**Briefing: What Splitting Files Requires in a Claude Code Plugin**

Dividing a Claude Code plugin into many files works differently for hooks, commands and skills. These points come from the component-patterns reference of the plugin-structure skill, in the plugin-dev plugin of anthropics/claude-plugins-official.

**Hooks.** Claude Code calls hooks when matching events occur. The reference offers three layouts: a monolithic single `hooks.json`, event-based organization with separate files per event type, and purpose-based organization with hook scripts grouped by function. The event-based layout needs an extra step. It keeps files such as `pre-tool-use.json`, `post-tool-use.json` and `stop.json`, and `hooks.json` brings them together, as this sketch illustrates:

```json
{
  "PreToolUse": ${file:./pre-tool-use.json},
  "PostToolUse": ${file:./post-tool-use.json},
  "Stop": ${file:./stop.json}
}
```

Claude Code doesn't support these file references, so a build script must combine the files.

**Commands.** Claude Code doesn't discover nested commands automatically. In the "Plugin Within Plugin" pattern, where a `core/` directory sits beside optional extensions, the `plugin.json` manifest names each command directory in its `"commands"` array. That means `"./core/commands"` plus one path per extension, of the form `"./extensions/extension-a/commands"`.

**Skills.** The "Skill with Rich Resources" pattern spreads one skill across every resource type inside its own directory. `SKILL.md` supplies the overview and explains when each resource applies. Detailed guides in `references/` are loaded as needed, `examples/` contains code samples to copy and paste, `scripts/` contains executables such as test runners, and `assets/` stores templates and configurations.